**Where the unfinished block went**

An app renders only the complete blocks of a final response and ends up with a blank reply. The cause: the response stopped partway through its only block, and an unfinished block isn't counted among the complete ones, which leaves `content` empty. In the Claude API's Resumable Messages beta (`resumption-2026-10-08`), the app can still display that output, except when `stop_reason` is `refusal`. A streaming client has it in the block's stream events. The response also carries it in the field `incomplete_content`.